**Install to entire organization (Slack Enterprise Grid)**

**Install to entire organization** is the option used to reinstall the org-wide Claude app on Slack Enterprise Grid, and it is reached from inside one of the Grid's workspaces. It is the fix when Claude Tag answers `@Claude connect` with the Grid version of the out-of-date message, which names "this Slack organization's Claude app installation" and asks a Slack organization admin to perform the reinstall.